**How Claude uses `readOnlyHint` and `destructiveHint`**

`readOnlyHint` and `destructiveHint` are annotations on an MCP tool: `readOnlyHint: true` marks a read-only tool, and `destructiveHint: true` marks one that modifies or deletes data. Claude can use them to decide when to ask the user for confirmation. Read-only tools can run without confirmation on each call, and destructive tools can require it. Neither outcome is guaranteed by the hint, because it can depend on the user's settings, the organization's settings, and the conversation's permission setting.